**If I paste a tx hash into the TRES Finance plugin, I just get a picture, right? I'd have to work out the story myself?**

You get words as well. After the flow diagram, the plugin's tres-tx-story skill tells Claude to write a plain-language explanation of 3–6 sentences. It covers four points. The first is what happened, meaning the core action such as a swap, transfer, deposit or stake. The second is who was involved, naming the wallets and contracts in plain terms. The third is what moved, with the assets and their direction. The last is the net result: what the organization's wallets ended up with or paid out.